An IT developer at a property-management company is scripting an account cleanup. Leasing agents use the Claude chat product on a company plan bought through AWS Marketplace, and the developer has been following account instructions written for Claude Platform on AWS. The steps don't match what the developer finds.

The mismatch comes from mixing up two products that share a storefront. Claude Enterprise procured through AWS Marketplace is a claude.ai plan, meaning the Claude chat product. It is not an API platform, it is managed at claude.ai, and its account and migration behavior differ from those of Claude Platform on AWS. The Claude Help Center at `support.claude.com` covers it.

Claude Platform on AWS is the Claude API platform, managed in the Claude Console and the AWS Console. The developer would turn to it for calling Claude from code with AWS Marketplace billing.